Over two years, an online bookshop has piled up dozens of prewritten customer messages, and Tomás, who handles its customer communications, no longer remembers which ones exist or what blanks each one needs filled in.

In Sent, a service for messaging customers over SMS, WhatsApp and RCS, messages are sent as templates, and templates have variables. The Sent connector for Claude can search templates by name, status or category, fetch a template together with its variables by ID or by name, and delete templates that are unused. The tools behind this are `templates.list`, `templates.get`, `templates.get_by_name` and `templates.delete`. Tomás could ask Claude to find the templates in one category, show the variables of the one he needs, and remove those the shop no longer sends.